# Design note: data model for a federation rule inventory

**Purpose.** We want an internal inventory of the workload identity federation rules in our Anthropic organization. The data comes from the Claude API's List Federation Rules endpoint, `GET /v1/organizations/federation_rules`, which belongs to the beta organization API and lists the organization's federation rules. The job authenticates with an `org:admin` OAuth access token, because the endpoint does not accept Admin API keys.

**Request headers.** Besides `Authorization`, the endpoint accepts two headers, and both are optional. The client will expose `anthropic-version` as a single string setting, initially `2026-10-21`. It will model `anthropic-beta` as a list, since that header is an array of `AnthropicBeta` values, and will leave it unset to begin with.

**Storing `match`.** The example response gives each rule a `match` object like this:

```json
{
  "audience": "audience",
  "claims": { "foo": "string" },
  "condition": "condition",
  "subject_prefix": "subject_prefix"
}
```

We will store `audience`, `condition` and `subject_prefix` as text columns. The `claims` member is an object of string values, so it gets a child table of key and value pairs instead of a fixed column.

**Storing workspace fields.** A rule carries three workspace fields, and we will keep all three as returned without merging them. `applies_to_all_workspaces` maps to a boolean column. `workspace_id` maps to a text column. `workspace_ids` is an array of strings and maps to a child table. The last two names differ by one letter, so the loader's tests will check that each is read separately.